**Starting MCP Server Dev**

The MCP Server Dev plugin for Claude has a guided workflow for building MCP (Model Context Protocol) servers, and there are two ways to start it. The first is to invoke the entry skill, `build-mcp-server`, with its command:

```
/mcp-server-dev:build-mcp-server
```

The second is to ask in plain words, "help me build an MCP server". Either route begins the same guided workflow.